Marta supports an older integration server at a logistics firm, and it adds a character set to the header of every form upload it sends. Her plugin upload to Claude comes back as HTTP 400 even though the files look correct.

The upload goes to the Plugins API's Create Plugin endpoint, `POST /v1/organizations/plugins`. If `error.details.error_code` in the response body is `unsupported_charset`, the request's `Content-Type` header named a charset other than UTF-8, ISO-8859-1 or US-ASCII. Marta has two fixes: configure the server to name one of those three, or send the request with no charset at all, as this cURL header does:

```bash
-H 'Content-Type: multipart/form-data'
```

Her firm can use the endpoint because it is a Claude Enterprise organization. The Plugins API is unavailable to Claude Platform (Claude Console) organizations and to organizations with HIPAA readiness enabled.